**Running the eval report builder after the baseline**

The report builder, available in full and lite forms, can be run on the flow directory as soon as the baseline exists when hill-climbing a Claude-powered app. The baseline is the eval run of the unmodified app. At that stage only a single variant is on disk: just `baseline/`, or no `_state.json` yet. The full viewer then shows only the Evals and Transcripts tabs. Its Summary tab hides automatically until a second variant is available for comparison.